Small print in a chart legend or a tight cluster of data points may need a deeper look from the model. Claude Fable 5.1 can get that look through a tool that takes a selected area of the image and returns it cut out and enlarged, so specific details can be inspected more closely. This is an image-cropping tool, and developers who want a definition that works can find one at https://platform.claude.com/cookbook/multimodal-crop-tool, the crop tool recipe.